The Claude Enterprise Analytics API (Enterprise plan only) includes org-wide summaries with Claude Cowork DAU, WAU, and MAU counts, meaning daily, weekly, and monthly active users. They sit alongside the Chat and Claude Code figures so that adoption can be compared across products. The API also has skill and connector rankings, in which each entry shows how many Claude Cowork sessions invoked that skill or connector.